A checklist is taking shape at a parking-permit software vendor: for each Claude workflow, will a view by Anthropic staff leave a record? The developer needs a rule to apply row by row.

The rule is the definition of covered content in Access Transparency, the feature that gives eligible customers an `anthropic_access` activity for each human view. She can test each row in order:

1. The content must be prompts or responses sent through the Claude Messages API or Claude Code sessions.
2. The API or feature must be marked eligible for zero data retention (ZDR) in the feature eligibility table of Anthropic's data retention guide.
3. The product or platform must be listed as covered in the Surface eligibility table.
4. No exclusion may apply. On Claude Platform (the Claude API), for example, data in customer-owned storage has no record.